Luis teaches a biology class of 200 students. He tried asking everyone to submit full chatbot transcripts with their lab reports, and he spent weeks reading them without a clear way to grade what he saw. He wants to evaluate how well students work with AI and still get his weekends back.

Teaching AI Fluency on Claude Academy covers both halves of his problem. It teaches educators to apply three kinds of assessment strategy, outcome-based, process-based, and reflection-based, to evaluate the 4D competencies of the AI Fluency Framework. It also teaches them to design authentic, iterative assignments that develop AI Fluency while keeping grading manageable. Luis can find two lessons on designing assessments and assignments in the part titled "Assessing AI Fluency," and he can use them to redesign his lab report task.